**Does RocketReach's Claude connector handle trigger-based prospecting? And is intent data the same on every plan?**

It does support prospecting on signals, but intent data is not uniform across plans. RocketReach's Claude marketplace listing names four kinds of signal: companies hiring for specific roles, company news such as funding, people who recently changed jobs or were promoted, and buyer intent. The listing attaches a condition to the last one, in its words "intent depth depends on your plan". How much buyer intent detail you see through the RocketReach connector in Claude therefore varies with the plan you hold. That caveat is stated only for intent, not for the other three signals.